Confirming a fix and shipping it can both be handled through prompts. A request like "Write a test that reproduces this bug" leads to tests being generated and run, checking that the bug is gone and nearby behavior is still stable. Once those tests pass, "Commit these changes and open a PR" produces descriptive commit messages and a pull request description, with changes and tests linked. Anthropic's October 2025 article "Fix software bugs faster with Claude" describes this workflow for Claude Code, its command line coding tool.